**New to this: which statuses can a manual control have in Anthropic's Compliance API security posture endpoint?**

An attestation is a person's recorded statement about a control, and four statuses are specific to manual controls:

- `attested_completed`: an attestation valued Completed (`completed`) is in effect. Rated `passed`.
- `attested_accepted_risk`: an attestation valued Accepted risk (`accepted_risk`) is in effect. Rated `passed`.
- `not_attested`: no attestation is in effect. Rated `not_attested`.
- `attestation_not_enabled`: nobody is able to attest to the control. Rated `not_attested`.

The last two share a rating in the API but look different on the Security posture page, which labels `not_attested` as Not attested and `attestation_not_enabled` as Descriptive. A manual control can also have statuses shared with other kinds: `failed`, `not_applicable` or `not_evaluated`.